**Q: How do I tell where Claude Desktop got its config from?**

Generate a diagnostic report in the app. In Claude Desktop, go to **Help > Troubleshooting > Generate Diagnostic Report**, which lets you see where the app read its configuration from. This is the starting point for troubleshooting an Enterprise Admin Console setup, the option in which Anthropic hosts your organization's Claude Desktop 3P configuration in place of an MDM profile or a bootstrap server. A working setup has two visible signs: the account menu at the bottom of the sidebar shows your organization's name, and **Settings > Privacy** names your inference provider. If either is missing, generate the report and then look at what the user sees on screen.